**Browser use tool: end-user notice and consent**

The browser use tool (`browser_toolset_20260801`) lets Claude navigate, read, and interact with webpages in a browser that your application runs. It brings risks that standard Claude API features do not have, because Claude reads and acts on open-web content and any page can include text written to manipulate it. Before you enable the tool in a product, inform your end users of the relevant risks and obtain their consent.